Where should the cache markers go? A developer asks this while building a board-game rules referee on the Claude API. Each request has two parts: a fixed system prompt containing the full rulebook, and a conversation that gains a few messages with every disputed move. Her current code recalculates marker positions by hand on each turn.

Those markers are prompt cache breakpoints, and for multi-turn agents the recommended placement is a combination of two things:

1. One explicit breakpoint on the static system prefix, which here is the rulebook.
2. Top-level automatic caching for the conversation tail, which here is the growing exchange about moves.

The explicit breakpoint covers the part that never changes, and automatic caching covers the part that keeps growing. The second half carries a condition: it applies where automatic caching is available, so she should confirm availability for her setup.